**Looking up one member's personal Plugins, even after removal**

An administrator of a Claude Enterprise organization (without HIPAA readiness enabled) can list just the Plugins in a particular member's personal plugin marketplaces through the Claude API. This also works for someone who has been removed from the organization, because a removed member's ID remains a valid value. The ID begins with `user_`:

```
GET /v1/organizations/plugins?owner_user_id=user_01WxYzAbCdEfGhJkMnPqRsTu
```

The List Plugins query parameter that performs this filtering is `owner_user_id`.